Managing data classifications through an AI assistant is one of the capabilities stated for the Collibra plugin in the Claude marketplace. Collibra's MCP server, the bridge to the enterprise data intelligence platform, has two tools with "data_classification_match" in their names. One is for adding, `add_data_classification_match`, and the other is for removing, `remove_data_classification_match`.